**I just learned caching helps with Claude API rate limits. What should I be caching, and how do I tell if it's working?**

Cache whatever repeats from one request to the next. Good candidates are:

- system instructions and prompts
- large context documents
- tool definitions
- conversation history

This helps because tokens read from the prompt cache don't count toward the default input tokens per minute (ITPM) limit, so effective caching can substantially raise real throughput under the limits you already have. To check the results, open the Usage page in the Claude Console at `platform.claude.com/spending/api-usage` and watch your cache hit rate, then tune what you cache based on it.